Your agreement with Anthropic is what makes the Safety Case workflow on Claude Platform available, the workflow in which Anthropic asks your team to investigate a set of messages and your team writes back a response file. Examples of such an agreement are the Service Specific Terms, the Commercial Terms of Service, and the Internal use only terms. The feature offered under them is Enterprise Frontier Safeguards, and its release status is beta.